Claude Managed Agents (beta), which replaces a hand-written agent loop with managed infrastructure, supports twenty models, grouped here by family:

- Fable: `claude-fable-5-2`, `claude-fable-5-1`, `claude-fable-5`
- Mythos: `claude-mythos-5-2`, `claude-mythos-5-1`, `claude-mythos-5`, `claude-mythos-preview`
- Opus: `claude-opus-5-6`, `claude-opus-5-5`, `claude-opus-5`, `claude-opus-4-8`, `claude-opus-4-7`, `claude-opus-4-6`, `claude-opus-4-5-20251101`
- Sonnet: `claude-sonnet-5-6`, `claude-sonnet-5-5`, `claude-sonnet-5`, `claude-sonnet-4-6`
- Haiku: `claude-haiku-5-5`, `claude-haiku-4-5-20251001`

The chosen ID goes in the `model` field of the agent definition.